An operations lead is writing a short guide for new bookkeepers on when to reach for each tool in the TRES Finance plugin for Claude Code. One entry has to explain which situations call for correcting the prices on token trades.

That entry covers `tres-asc845-swap-reprice-skill`. It is meant for a swaps or trade clearing account that has a non-zero residual after month-end, and for a user who wants to apply ASC 845 (Nonmonetary Transactions) to a population of swap transactions. Certain phrases are also listed as triggers: "setBatchUseCounterpartyFiatValue", "counterparty fiat value", "swap repricing", "clearing account net to zero" and "equal value exchange". In each case the skill reprices the inflow legs of swaps, the assets received, to match the outflow legs, the assets surrendered, so that the clearing account ends at zero.